`BetaManagedAgentsGlobToolConfigParams.Type` is an optional one-value property, and it keeps its enum in v13 of the Claude API C# SDK (API version `2026-10-21`). Only required one-value properties lose theirs. Among the enums for optional properties, two beta ones carry a different name in v13 than in v12.

```text
v12                                        v13
BetaManagedAgentsBashToolConfigParamsType  Anthropic.Models.Beta.Agents.Type
BetaPackagesType                           Anthropic.Models.Beta.Environments.Type
```